The Parallel Search plugin in the Claude marketplace lists 12 tools: `web_search`, `web_fetch`, `web_research`, `web_decisions`, `find_verticals`, `search_vertical`, `image_search`, `send_feedback`, `web_monitor_create`, `web_monitor_list`, `web_monitor_events` and `web_monitor_cancel`. The listing cautions that tool availability varies by account and client, so the set a particular user can call may differ from the full list shown on the page.